Close to three inches for a 2nd grader and no less than an inch and a half for a 10th grader: these are the amounts of room Claude leaves for an answer on a printable worksheet, with the student's grade setting the size. The room sits beneath the prompt as bare white paper, unfilled, without rounded corners and without even a faint border. Anthropic's `k12-lesson-plan-creation` skill calls this area an answer space and gives the rule in its Design canvas guide, `claude-artifact.md`.